The clinical-trial-protocol skill in Anthropic's anthropics/healthcare repository gives several study record retention periods. Under ICH-GCP (good clinical practice), it states a minimum of 2 years after the last approval of a marketing application, or longer per local regulations. For devices under 21 CFR 812.140, it gives 2 years after the investigation is terminated or concluded. For drugs under 21 CFR 312.62, it gives 2 years after the marketing application is approved or 2 years after the Investigational New Drug application (IND) is closed. The sponsor specifies the exact period, typically 15-25 years.